**Allowed network hosts and web fetch**

**Allowed network hosts**, on the Claude for Government Config page, is the agency's egress allowlist, the list of hosts that may be reached. In the Chat and Cowork modes of Claude Desktop, every web page fetch is checked against it before the request is made. If the page redirects, each hop is checked again. Entries match by name, and the address that a name resolves to is not what gets compared.